**Q: Planning an internal admin tool for our Claude organization in TypeScript. Before I commit: what does the SDK's Admin API support include, and what's missing?**

As released on August 26, 2026, `client.beta.organization` in the TypeScript SDK covered organization info, members, invites, workspaces and workspace members, API keys, rate limits, service accounts, workload identity federation issuers and rules, and customer-managed encryption keys. The `ant` CLI and the Python, C#, Go, Java, PHP, and Ruby SDKs got the same coverage.

Two areas were left out and remained curl-only: usage and cost reports, and the Claude Enterprise user-management and analytics endpoints. If your tool needs a spending view, for example, that part can't go through the SDK methods from this release.